# Code review: the `generate_haiku_prompt` function

This review covers a Python function from the Claude Cookbook recipe "Using Haiku as a sub-agent". There, an orchestrator model writes the instructions that sub-agent models follow when they each read one quarterly earnings report. `client` is an `Anthropic()` instance from the Anthropic Python SDK.

```python
def generate_haiku_prompt(question):
    messages = [
        {
            "role": "user",
            "content": [
                {
                    "type": "text",
                    "text": f"Based on the following question, please generate a specific prompt for an LLM sub-agent to extract relevant information from an earning's report PDF. Each sub-agent only has access to a single quarter's earnings report. Output only the prompt and nothing else.\n\nQuestion: {question}",
                }
            ],
        }
    ]
    response = client.messages.create(model="claude-opus-5-5", max_tokens=2048, messages=messages)
    return "".join(block.text for block in response.content if block.type == "text")
```

**Model choice.** The call names `claude-opus-5-5` directly and does not use the recipe's `MODEL_NAME` constant. That is correct. `MODEL_NAME` is set to `"claude-haiku-5-5"`, the extraction model, whereas prompt writing belongs to the orchestrator, Claude Opus 5.5. The request sets `max_tokens` to 2048.

**The scope sentence.** The request states that every sub-agent sees a single quarter's report and nothing more. Keep that sentence, since it tells Opus what the reader of its prompt will have in hand.

**The output instruction.** "Output only the prompt and nothing else" matters because of how the return value is used. The recipe assigns it with `haiku_prompt = generate_haiku_prompt(QUESTION)` and sends that text to the Haiku sub-agents without editing, so any extra commentary in the response would become part of their instructions.

**Reading the response.** The `content` of a Messages API response is iterated block by block. The return line keeps the blocks whose `type` is `"text"`, skips any others, and concatenates their `text` values into one string.